API errors returned by Claude Models on Google Cloud (Anthropic managed) are handled by Anthropic Support. The offering is the Claude API operated by Anthropic, so an error from an API call counts as a matter about Claude itself, even though your requests reach the API through a Google Cloud project. Google Cloud Support has a different scope, limited to your Google Cloud account, access, and billing. Contact details are at https://support.claude.com/en/articles/9015913-how-to-get-support.